Terraform state for a configuration built on the Anthropic Terraform provider (`anthropics/anthropic`) should have one reader: the pipeline that applies the configuration. Keep the state, which is Terraform's record of the resources it manages, in a remote backend that is encrypted, versioned, access-logged and access-controlled, and that supports locking. All five properties are expected together.